Staff at a city library want their Claude agent to check which branch holds a given title. The catalog lookup is available only through an MCP server on the library's internal network, so a developer has been pasting search results into the conversation by hand.

If the agent runs in a self-hosted sandbox, a beta feature of Claude Managed Agents, the worker can serve the lookup itself. The worker is the process on your infrastructure that executes the agent's tool calls, and it can serve your own custom tools, including tools from an MCP server inside your network. Wrapping the catalog server as custom tools means no MCP tunnel is needed.

An MCP tunnel, which controls how Anthropic reaches MCP servers in your network, is the independent alternative. With self-hosting, tool inputs and outputs still flow to Managed Agents on Anthropic's side.